**Finding out when a Managed Agents thread was archived, created or changed**

Whether a Claude Managed Agents thread on Amazon Bedrock (beta) has been archived can be read from one nullable value on its session thread object: a date-time gives the moment of archiving, and null means the thread is not archived. That value lives in `archived_at`. The moment the thread came into existence is stored in `created_at`, while the time of its most recent update is stored in `updated_at`, each as a date-time string such as `2026-03-15T10:00:00Z`.